**Q: I'm new to our legal ops team and trying to picture the top of one of these documents. What goes above the executive summary in the aia-generation skill's default assessment?**

The default AI impact assessment template in the aia-generation skill (ai-governance-legal plugin, anthropics/claude-for-legal) starts with a work-product header, which differs according to the role of the person using the plugin. Below it come the title and a block of identifying fields:

```markdown
# AI Impact Assessment: [System/Feature Name]

**Prepared by:** [name] | **Date:** [date] | **Status:** DRAFT / APPROVED
**System owner:** [name] | **AI governance reviewer:** [name]
**Governance tier:** [Standard / Elevated / High]
**Track:** [Fast track / Full assessment]
```

A reader can therefore see who prepared it and when, whether it is a draft or approved, who owns and reviews the system, its tier and its track.